Halfway through drafting a newsletter, an email-marketing agent seems to freeze. No error appears, the work is unfinished, and the Claude Managed Agents session has simply gone idle right after the agent reached for its send tool.

The session is probably waiting for permission. When a tool call evaluates to `ask`, the tool-use event carries `evaluated_permission === 'ask'` and the session goes idle until the client decides. That event is one of three types: `agent.tool_use`, `agent.mcp_tool_use` or `agent.custom_tool_use`. With async tools only the call waits, and the idle might not come.

The client gives its decision with a `user.tool_confirmation` event. Here it is in the TypeScript SDK, where `event` is the waiting tool-use event:

```ts
await client.beta.sessions.events.send(session.id, {
  events: [{
    type: 'user.tool_confirmation',
    tool_use_id: event.id,
    result: 'allow',
  }],
})
```

Sending `result: 'deny'` refuses the call instead.